**Comparing Three Zoom Phone Scope Groups: Common Areas, Dashboard and Device Line Keys**

The file `skills/oauth/references/granular-scopes.md` belongs to the partner-built Zoom plugin in the anthropics/knowledge-work-plugins repository. It pairs Zoom API endpoints with granular OAuth scopes, which are colon-separated strings such as `phone:read:call_qos:admin`. Three neighboring Zoom Phone groups in that file differ in the suffixes and actions that they list.

| Group | Variants listed | Actions that appear |
|---|---|---|
| Common Areas | `:admin`, `:master` | read, write, update, delete |
| Dashboard | `:admin`, `:master` | read only |
| Device Line Keys | no suffix, `:admin`, `:master` | read, update |

Common Areas endpoints each come in exactly two variants, ending in `:admin` and `:master`. The settings endpoints show all four actions in use. Settings are read with `phone:read:list_common_area_settings`, added with `phone:write:common_area_setting`, changed with `phone:update:common_area_setting` and removed with `phone:delete:common_area_setting`, and each of those names carries one of the two suffixes.

Dashboard endpoints have the same two variants, but all of their scopes start with `phone:read:`. One example is "Get call QoS", which the file lists with `phone:read:call_qos:admin` or `phone:read:call_qos:master`.

Device Line Keys is the only one of the three groups that includes an unsuffixed form. "Get device line keys information" is listed with `phone:read:device_line_keys`, `phone:read:device_line_keys:admin` and `phone:read:device_line_keys:master`. Its companion endpoint, "Batch update device line key position", is listed with `phone:update:device_line_keys`, `phone:update:device_line_keys:admin` and `phone:update:device_line_keys:master`.